Marco, a support engineer at a furniture retailer, writes tidy, formal test questions for his chatbot, and they sound nothing like shoppers. The Claude Cookbook recipe "Generate synthetic test data for your prompt template" (August 2024), a Python notebook for the Claude API with the model set to `claude-sonnet-5-5`, has Claude plan each template variable before inventing a value for it. In the recipe's example output for an Acme Corporation customer support template, the plan treated the QUESTION variable as something a human customer would type into a chat widget or support form. The plan called for a casual message, one to a few sentences long, perhaps with a bit of frustration or missing context. Marco can run the notebook on his own template, read the plan for his question variable, and edit it toward that customer voice.